**Which bad replies push toward the circuit breaker?**

*Our Inference hooks server sometimes redirects, sometimes answers slowly. I assume anything that eventually returns 200 is safe?*

A 200 alone isn't enough. The circuit breaker in Claude Enterprise Inference hooks halts enforcement after sustained failures from your AI security server, and three reply errors count toward it outside shadow mode:

* `DlpWebhookTimeoutError` means no verdict came back within the timeout you set.
* `DlpWebhookStatusError` means the status was something other than 200. A redirect qualifies.
* `DlpWebhookResponseError` means the status was 200, but the body was not a valid verdict or was larger than 64 KiB.

A `DlpWebhookStatusError` entry in **Recent errors** may also show the status your server returned and the size of the body Anthropic sent, for example `HTTP 413` · `1.3 MB`.